# Decision guide: pre-set or custom theme in theme-factory

**Does the skill fit the job?** The theme-factory skill, found at `skills/theme-factory/SKILL.md` in Anthropic's GitHub repository anthropics/skills, is a toolkit for styling artifacts with a theme, meaning a combination of colors and fonts. Slides, docs, reports and HTML landing pages are among the artifacts it covers. It provides two routes: 10 pre-set themes that can go on any artifact, or a new theme generated on the fly.

**Does a pre-set theme match the look you want?** The skill's short descriptions help with this check. The cases below cover five of the 10 themes.

- For a cool and crisp, winter-inspired look, the match is Arctic Frost.
- When soft and sophisticated dusty tones are wanted, Desert Rose fits.
- A bold and modern tech aesthetic points to Tech Innovation.
- Fresh and organic garden colors belong to Botanical Garden.
- Dramatic and cosmic deep tones describe Midnight Galaxy.

**What if none of the existing themes works?** In that case the skill has Claude create a custom theme that resembles the pre-set ones. Any basic description that has been provided guides the choice of appropriate colors and fonts. The theme also receives a name similar to the existing names, one that describes what its font and color combination represents.

**What happens before a custom theme is used?** Claude is to show the generated theme for review and verification. Applying it to the artifact comes after that review.